**I maintain a shared client wrapper with a single "fast" toggle. What should it do per platform for Claude Fable 5.2?**

Branch on the platform:

- **Claude API:** send `speed: "fast"` in the Messages API request.
- **Claude Models on Google Cloud (Anthropic managed):** the same `speed: "fast"` setting.
- **Claude Models on Google Cloud (Google managed):** `speed: "fast"` again, at prices Google Cloud sets.
- **Claude in Microsoft Foundry:** supported for deployments hosted on Anthropic. Send requests to a `claude-fable-5-2-fast` deployment and leave out `speed`.
- **Claude Managed Agents:** remove `speed: "fast"`.

For any other platform or hosting option, check fast mode availability for the model you're moving to. Where that model isn't listed, the wrapper must drop `speed: "fast"`.